**A gateway that relays requests to Anthropic**

Not every Claude API request travels straight to Anthropic's inbound IP addresses, the ranges a network normally connects to for the Claude API. On one platform, a Google Cloud gateway receives the request and passes it on to Anthropic. That platform is Claude Models on Google Cloud (Anthropic managed), and the host your application's API requests are addressed to is `claude.googleapis.com`.